**Code review: a Python model picker built on the Claude Models API**

The submitted helper takes one model entry, parsed as a dict from the JSON that `GET /v1/models` returns.

```python
def describe(model_id, model):
    return {
        "group": model_id.split("-")[1],
        "code_tool": model["capabilities"]["code_execution"],
    }
```

**Grouping.** Splitting the ID is unnecessary. Since October 1, 2026, each model has a `line` field meant for grouping; Claude Opus 4.5 and Claude Opus 4.6 both return `opus`. It is `null` for a model in no line, so handle `None`.

**Wrong capability.** The top-level `capabilities.code_execution` tells you whether code can call the request's other tools. Whether the model accepts the code execution tool is in `capabilities.server_tools.code_execution`. Its parent, `capabilities.server_tools`, was added on October 6, 2026, and covers web search as well.

**Missing thinking check.** The picker offers a "thinking off" switch that sends `thinking: {type: "disabled"}`. Read `capabilities.thinking.types.disabled`, available since October 5, 2026, to learn whether the model accepts that value. For Claude Sonnet 5.5, send `thinking: {"type": "between_tools"}` in place of `"disabled"` to turn off up-front thinking, at `high` effort or below. The field `capabilities.thinking.types.between_tools`, added on October 15, 2026, reports support for that type.

```python
def describe(model):
    caps = model["capabilities"]
    return {
        "group": model["line"] or "ungrouped",
        "code_tool": caps["server_tools"]["code_execution"],
        "thinking_disabled": caps["thinking"]["types"]["disabled"],
        "thinking_between_tools": caps["thinking"]["types"]["between_tools"],
    }
```

All of these fields also come back from `GET /v1/models/{model_id}`.